**Which columns can be empty in a table of reported bugs?**

Tomás is designing a database table to store the problems his TypeScript Agent SDK app reports about a codebase. He has to decide which columns are `NOT NULL`, and his first guess crashed on a row that had no line number.

The `findings` array in `ReportFindingsOutput`, returned by the `ReportFindings` tool (Claude Code v2.1.196 or later), settles it. Three strings are always present on a finding: `file`, `summary` and `failure_scenario`. Everything else is optional:

```typescript
{
  file: string;
  line?: number;
  summary: string;
  failure_scenario: string;
  short_summary?: string;
  category?: string;
  severity?: "important" | "pre_existing" | "nit";
  verdict?: "CONFIRMED" | "PLAUSIBLE";
  outcome?: "fixed" | "skipped" | "no_change_needed";
}
```

Tomás makes the three required fields mandatory columns and lets `line`, `short_summary`, `category`, `severity`, `verdict` and `outcome` be null. The `verdict` values are uppercase, while those of `severity` and `outcome` are lowercase, so his check constraints must match that casing.